**Organization settings > Connectors: removing a custom connector**

**Organization settings > Connectors** is where an Owner on a Claude Team or Enterprise plan removes the organization's custom connector. Open the three-dot menu on the connector's row, select the removal option, such as **Remove from your team** or **Remove from your organization**, and confirm. The connector is removed for everyone in the organization. On Enterprise plans, a member whose custom role includes managing the organization's libraries can do this as well.